# How Claude Code's runtime errors are organized

A runtime error is a message that Claude Code displays while it is running, as opposed to a failure during installation. The Claude Code error reference at code.claude.com/docs/en/errors lists these messages with a way to recover from each one. It also covers what to check when responses seem off even though no error has appeared. Setup problems, such as `command not found` or a TLS failure while installing, belong to a separate page called "Troubleshoot installation and login."

One reference serves three surfaces. The CLI, the Desktop app and cloud sessions all wrap the same Claude Code CLI, so the same errors and recovery commands apply to all three. Wrapper and IDE errors are the exception, because the program that launches Claude Code prints them and Claude Code does not.

Most of the messages trace back to the Claude API. Claude Code calls that API for model responses, so most runtime errors map to an underlying API error code. The Claude Code reference explains what an error means inside Claude Code and how to recover, while the Claude Platform error reference holds the raw HTTP status code definitions.

Server errors are one category of runtime error. These messages are among its members:

```
API Error: 500 Internal server error
API Error: Repeated 529 Overloaded errors
API Error: No response from API
Opus is experiencing high load
Fable is experiencing high load
Agent terminated early due to an API error
```

The first two messages show their status code, 500 or 529. The other four show no number, yet they are classed as server errors all the same.